**Q: Is this a bug? Claude's streamed web search block has `"input":{}`, yet the search clearly ran with some query.**

It is expected. In a Messages API stream, the `content_block_start` event of a `server_tool_use` block (the web search call) carries an empty `input`. The query follows in `content_block_delta` events of type `input_json_delta`, each holding a string fragment in `partial_json`. Anthropic's Claude Opus 5.6 example sends these fragments in order:

```text
""
"{\"query"
"\":"
" \"weather"
" NY"
"C to"
"day\"}"
```

The first fragment is empty, and others split words, as `" NY"` followed by `"C to"` shows. Joined together they form `{"query": "weather NYC today"}`. Append each fragment to a string, then parse the string as JSON when that block's `content_block_stop` event arrives.